# Worked Example: A First Run of the Autonomous Coding Agent Demo

A developer wants to try the Autonomous Coding Agent Demo, the `autonomous-coding` project in Anthropic's anthropics/claude-quickstarts repository, which builds applications over multiple sessions with the Claude Agent SDK. Claude Code and the Python dependencies are already installed.

**First attempt.** The developer launches the demo and runs into the "API key not set" problem. The fix is to make sure `ANTHROPIC_API_KEY` is exported in the shell environment, so they export it and try again:

```bash
export ANTHROPIC_API_KEY='your-api-key-here'
python autonomous_agent_demo.py --project-dir ./my_project --max-iterations 3
```

**Second attempt.** This time the session starts, but for several minutes it looks stuck. According to the demo's README, an apparent hang on the first run is normal. Session 1 belongs to the initializer agent, which reads `app_spec.txt` and writes `feature_list.json`, and producing its 200 detailed test cases takes significant time. The developer looks at the terminal for `[Tool: ...]` output, sees it, and takes that as confirmation that the agent is working.

**Planning the next demo.** Each later coding iteration can take 5-15 minutes depending on complexity, and the full set of 200 features typically needs many hours. Wanting something faster next time, the developer opens `prompts/initializer_prompt.md`, finds the "200 features" requirement, and lowers the number. That edit is how the demo's feature count is adjusted.